A general manager skims dozens of cost sheets and fears mistaking a price built from an emailed description for one backed by a drawing. The quote-build skill of the Claude for Manufacturing plugin puts the warning at the top. For a path A line, meaning text specifications and no drawing, the first line inside the internal sheet's delimiters reads:

*"ROM — rough order of magnitude. Path A: text specs, no drawing. Not a firm quote and not releasable as one."*

The notice is there because every dimension on such a line was read from text and no tolerance came from a drawing. Below it, the hours ladder, which bases each operation on the best available evidence, runs as usual. Every hour is labelled as it would be on any other line, so the manager can still see where each number came from.